A rollback of self-hosted Claude Managed Agents can change course midway, from redeploying the old release to restoring a database backup. The trigger is found in a log. If the old Docker Compose stack doesn't come up, run `docker compose logs`. On Kubernetes, read the migration job's log while the old server chart is deploying. In both cases the words to look for are `cannot downgrade`. Once they show up, skip the remaining redeploy steps and restore the backup, but on Kubernetes let the running Helm command fail first.